**Q: We rolled the Claude app out to only two of our Slack workspaces as a trial. A third team wants it now. Do I have to go back through the marketplace and install it again?**

No, you can extend the existing installation. Open your Slack management workspace and go to **Integrations > Installed apps > Add to more workspaces**. From there, turn on each workspace that should have the Claude app, including the third team's.

This path applies whenever the Claude app was first deployed to specific workspaces and you want to widen its reach afterward. The original choice between org-wide deployment and specific workspaces is made by a Slack admin at install time.